`async_tools`, the Claude Managed Agents field for letting an agent continue while tool calls run, is missing from older SDK and `ant` CLI versions, so use the latest version of whichever one creates your sessions. A second upgrade may be needed on the side that handles tools: if `EnvironmentWorker` or the session tool runner serves the session's calls, update it before you start using async tools.